**Q: Besides the models, which Anthropic API features has Cursor found important for coding agents?**

Michael Truell, co-founder of the AI coding platform Cursor, named two when Anthropic interviewed him. The first was prompt caching, which he called "incredibly important for models doing longer and longer range work." The second was access to fast versions of Anthropic models, which he said had been big for making coding agents useful. Both came up as features that mattered for agentic coding, where a model takes action and takes on whole tasks instead of just answering queries. As an example of where fast models helped, Truell cited Tab, one of Cursor's earliest features.